**Artifact commands in Claude Code**

Three entries in Claude Code's `/` command list deal with artifacts, which are items that can be published, opened in a browser, linked to and shared. One is a built-in command for finding them. The other two are bundled skills, which work like skills you write yourself: each is a prompt handed to Claude.

The built-in command is `/artifacts`. It lists the artifacts you own together with those shared with you. From the list you can attach an artifact to the session, open it in your browser, or copy its link. The command is available where artifacts are.

The first skill, `/artifact-capabilities`, answers the question of what a published artifact can do at runtime. It loads the reference for those runtime capabilities, such as calling your connectors or offering a file download, and the reference includes which of them your account has. It suits the moment when you want to know whether a planned feature, say a download, is open to you.

The second skill, `/artifact-diagramming`, concerns diagrams. It loads guidance for Claude to follow in artifacts on three topics: when a diagram helps, what to draw, and how to write inline SVG that stays legible in both light and dark themes. It requires Claude Code v2.1.221 or later.

Availability differs between the command and the skills. `/artifact-capabilities` and `/artifact-diagramming` are offered in only some of the sessions that have artifacts, so a session can list `/artifacts` and still lack either skill. Typing `/` followed by a few letters filters the menu to the matching commands available to you.